The deployment notes for a pet-food retailer's product-description writer have grown into a grid, with one row per Claude model and a separate ID cell for each of six hosting platforms. Most cells hold identical text, and the developer wonders whether that is a copy-paste error.

The repetition is correct. For the latest models, the Claude API model ID is also the ID on Claude Platform on AWS, Microsoft Foundry, Claude Models on Google Cloud (Google managed) and Claude Models on Google Cloud (Anthropic managed). Amazon Bedrock is the exception, with prefixed IDs. Two columns are enough:

| Model | Claude API and the four matching platforms | Amazon Bedrock |
| :-- | :-- | :-- |
| Claude Haiku 5.5 | `claude-haiku-5-5` | `anthropic.claude-haiku-5-5` |
| Claude Fable 5.2 | `claude-fable-5-2` | `global.anthropic.claude-fable-5-2` |

The Bedrock prefixes differ between these two models, so each Bedrock ID should be stored in full.